**Writing a retry rule for `transcripts_support`: yes or no?**

*Our tool handles both AWS and Google Cloud buckets.*

Branch on the bucket type. In Enterprise Frontier Safeguards (beta), the case arises when the Admin API attach request refuses the bucket in `transcripts_storage` with a 400, `error.details.error_code` is `storage_verification_failed`, and `error.details.failed_checks` holds one object whose `check` is `transcripts_support`.

| Bucket | Handling |
| --- | --- |
| Google Cloud Storage | Carry out what the object's `message` says, then send the request again. |
| Amazon S3 | Resending doesn't help. The `message` gives the reason. |

For S3, stop the loop and surface the `message` to a person. For Google Cloud Storage, the resend comes only after the fix.